Anthropic's official C# SDK has two MEAI adapters, and its contributor guide wants adapter tests to exercise both of them. A case that is specific to one flavour is the exception and lives in the derived test class for that flavour. Every other MEAI adapter test in the `anthropic-sdk-csharp` repository is written once, in the base class that those derived classes inherit from, which is `AnthropicClientExtensionsTestsBase`.